# Worked example: answering a slash command in Zoom Team Chat

Suppose a user types "/weather San Francisco" in Zoom Team Chat. Zoom sends the chatbot's server a webhook, an HTTP POST request, whose event is `bot_notification`. According to the Team Chat webhook guide in the partner-built Zoom plugin for Claude, that event fires for slash commands and also for direct messages to the bot, and it is where a bot processes commands, calls an LLM and replies.

**Reading the payload.** Here `cmd` is "San Francisco", the input after the slash command. `toJid` gives the channel or DM that should receive the answer, and `accountId` identifies the account. The remaining fields are `robotJid`, `userJid`, `userName`, `channelName` and `timestamp`.

**Producing the reply.** The guide's sample handler passes `cmd` to a processing function, which could be an LLM call, and sends the result back:

```javascript
async function handleBotNotification(payload, res) {
  const { toJid, cmd, accountId, userName } = payload;
  console.log(`${userName} sent: ${cmd}`);

  const response = await processCommand(cmd);

  await sendChatbotMessage(toJid, accountId, {
    body: [{ type: 'message', text: response }]
  });

  return res.status(200).json({ success: true });
}
```

**Meeting the deadline.** This handler waits for `processCommand` to finish before it returns 200. The same guide says Zoom expects a 200 response within 3 seconds and warns that awaiting a slow LLM call first may time out. Its recommended route checks the request's signature, acknowledges at once, and does the work afterward:

```javascript
app.post('/webhook', (req, res) => {
  verifyZoomWebhookSignature(req);
  res.status(200).json({ success: true });
  processWebhookAsync(req.body);
});
```

In that route, `verifyZoomWebhookSignature` compares the `x-zm-signature` header with an HMAC-SHA256 signature computed from the secret token, and it throws an error on a mismatch.